# Decision Guide: What to Ask Claude After the Comparison Spreadsheet

Once the Claude app has researched a set of travel destinations and built a spreadsheet comparing them, the conversation can continue in several directions. The right follow-up depends on how far along the decision is.

**The ratings don't reflect your priorities: refine the comparison.** Claude can reweight the analysis, add dimensions, or change the criteria to match what you value. Someone who cares most about culture and food can ask for a weighted score column that counts those two more heavily. Someone who doesn't speak the local languages can ask for a language barrier rating. Adventure activities and family-friendliness are other factors that might deserve more weight.

**Other people share the decision: ask for a presentation.** Claude can transform the spreadsheet data into a PowerPoint deck for a group. A sample request: "Create a PowerPoint presentation from this analysis—one slide per destination with key stats, images, and pros/cons. Make it visual and compelling since I'll be presenting to my family to decide together."

**The destination is settled: ask for an itinerary.** Claude can research the chosen place and lay out a day-by-day plan. Say what it should cover, for instance sights, neighborhoods to explore, restaurants for each meal, day-trip options, approximate costs and booking information.

**The next decision has nothing to do with travel: reuse the approach.** Claude's ability to research options and structure a comparison extends to any choice among multiple candidates, whether those are products, investments or job offers.